**Our team lead wants to know if Resumable Messages is generally available yet, and what terms cover it if not. Also, what do we add to the request?**

It's still in beta. Resumable Messages, the Claude Platform feature for picking up an unfinished turn with a resumption token, uses the beta header value `resumption-2026-10-08`.

On terms, Anthropic provides it as a beta feature under two things. One is the agreement you already have with Anthropic, for example the [Commercial Terms of Service](https://www.anthropic.com/legal/commercial-terms). The other is the Beta Services section of the [Service Specific Terms](https://www.anthropic.com/legal/service-specific-terms). Those are the documents to hand your team lead.